Ninout's connector for Claude supports interactive form design in chat. A user works out the form's structure, its questions, the choices offered for them, and its branching logic in conversation with Claude. The connector also creates and publishes forms, and it covers a wide range of use cases, from surveys to inquiry forms. It is the official connector for the Ninout platform.